When a Zoom Virtual Agent embed misbehaves on a web page, two things should be validated before anyone starts debugging business logic: the Content Security Policy (CSP) and the script host policy. This ordering is one of four hard guardrails for the Zoom Virtual Agent SDK on the web, as set out in the partner-built Zoom plugin in Anthropic's knowledge-work-plugins GitHub repository. The skill that states it is named `virtual-agent/web`.